**Design note: what users see when a Claude Code hook blocks or fails**

Teams that enforce project rules with hooks, the shell commands Claude Code runs at lifecycle events, should know which outcomes are visible in the transcript and where blocking has a limit.

*Blocks are usually explained.* On most events, a blocking error displays the message that came with the block, for example `Blocked: rm commands are not allowed`. A few events are exceptions: on `ConfigChange` and `Elicitation`, among others, no message appears.

*A failure notice is not a block.* A `PreToolUse:<tool> hook failed` notice followed by the hook's stderr is a non-blocking error. The hook did not stop the tool call. Failures can also be invisible, because on some events, such as `Notification`, a synchronous command hook that fails produces no notice.

*A `Stop` hook cannot block indefinitely.* When a `Stop` hook blocks, Claude keeps working instead of stopping. Claude Code overrides the hook once it has blocked eight times in a row with no tool call from Claude in between. The user then sees the turn end with a warning that the Stop hook blocked too many consecutive times.

*The cap is adjustable.* A `Stop` hook that legitimately needs more than eight iterations to converge can be given more room with `CLAUDE_CODE_STOP_HOOK_BLOCK_CAP`. A hook that hits the cap because it never checks for an earlier continuation needs a different change: it should read `stop_hook_active` from its JSON input and exit early when the value is `true`.